Falcon Guard is the feature of Local Falcon, an AI Visibility and local SEO platform, that monitors Google Business Profiles for unwanted changes. The Local Falcon MCP server in the Claude marketplace exposes it through six tools: `addLocationsToFalconGuard`, `pauseFalconGuardProtection`, `resumeFalconGuardProtection`, `removeFalconGuardProtection`, `listLocalFalconGuardReports`, and `getLocalFalconGuardReport`.